For organizations wanting to gauge AI Fluency among their people, Anthropic scheduled a 45-minute session promising to cover which things to examine beyond usage, how to gather them without a huge lift, and what good looks like. Kristen Swanson, Anthropic's Head of AI Fluency, was named as the person giving this practical look. The slot was 12:00 to 12:45 PM PT on October 13, 2026, and the webinar carried the title "Measuring AI Fluency at Your Organization."